Checking one logged value against claude.ai can show that an MCP tunnel install in Claude Enterprise is set up with the wrong domain. The tunnel's page has the right one, and the proxy prints its own as `tunnel_domain` in the error line. A difference between them calls for correcting the wrong tunnel domain or ID. Make this comparison when the proxy's log contains `refused inner TLS handshake`.